**Q: Tool output in Claude Code telemetry: possible?**

Yes, through traces. Setting `OTEL_LOG_TOOL_CONTENT=1` makes Claude Code log tool content in the `tool.output` span event. The variable is disabled by default.

```bash
export OTEL_LOG_TOOL_CONTENT=1
```

Three conditions matter. First, it requires tracing, Claude Code's optional export of distributed traces through OpenTelemetry, so a setup with only metrics and logs isn't enough. Second, the content is truncated at the content limit, which is 60 KB by default and is set with `CLAUDE_CODE_OTEL_CONTENT_MAX_LENGTH`. Third, the variable governs the `tool.output` span event, while span attributes carry tool content under their own separate gates.